**Self-serve Claude API accounts and the billing address**

Self-serve Claude API customers, meaning those in usage tiers 1-4, have a billing address that is tied to their payment method. Changing the address therefore means updating the payment method in the Claude Console. Customers on paid API contracts are handled differently and can edit the billing address directly under Settings > Billing > Billing Addresses.